**Reference: `ip-legal` commands grouped by what you give them**

The commands of the IP Counsel Plugin (`ip-legal`), part of Anthropic's claude-for-legal repository, take different inputs. Square brackets mark a placeholder for what the user supplies.

**Given the context of a dispute**

```
/ip-legal:cease-desist [context]
/ip-legal:takedown [context]
/ip-legal:infringement-triage [context]
```

The cease-and-desist command works in two directions: it supports sending a letter or triaging one that has come in. It applies the approval routing required by the user's CLAUDE.md, the practice profile written at setup. The takedown command covers three DMCA situations, which are sending a takedown, responding to a received notice and drafting a counter-notice. Infringement triage addresses whether a matter is worth pursuing, and how.

**Given a document or code**

```
/ip-legal:invention-intake [disclosure]
/ip-legal:ip-clause-review [file]
/ip-legal:oss-review [repo / file list]
```

Invention intake is a first-pass screen of an invention disclosure, and it considers novelty, obviousness, §101, bar dates, detectability and strategic value. Clause review takes an agreement and looks at its IP terms: assignment, license grant, IP indemnity and OSS (open source software) reps. The OSS review takes a repository or a list of files and checks license compliance, covering copyleft obligations, attribution and license compatibility.

**Listed with no argument**

```
/ip-legal:portfolio
/ip-legal:matter-workspace
```

The portfolio command is the tracker for registrations and renewals. It reports what is due, what has been filed and what needs action. The matter-workspace command manages workspaces through five operations: new, list, switch, close and none. It is intended for multi-client private practice only.